**Weird one: I started the TypeScript reference custom tool loop for Claude Managed Agents on a reused session, and it quit immediately, before I'd sent my prompt. Bug?**

That's intended. On startup the loop replays the session history, and if the last turn there is over, its `done` flag is true and it ends at once. Send the `user.message` event first, then start the loop.

The outer `while (true)` has three exits, where `sessions` is the SDK's `beta.sessions` resource:

```typescript
if ((await sessions.retrieve(session.id)).status === "terminated") break;
// after replaying history, and again after each streamed event:
if (done) break;
```

So it stops for a terminated session, for a finished turn found in the replay, or for a turn that finishes while streaming. On the way out it aborts whatever work is left: `for (const task of tasks.values()) task.abort();`.